`distinct_user_count` gives the number of distinct active users that a row represents in the Claude API's List User Activity response. It is set only for grouped rollups requested with `group_by[]` and is null for per-user rows. In date-range mode it is recomputed as an exact distinct count of the group's active members over the requested window, never a sum of per-day values. The endpoint needs a Claude Enterprise plan and a `read:analytics` key. A grouped request for one day looks like this:

```
GET /v1/organizations/analytics/users?date=2026-03-02&group_by[]=rbac_group_id
```